**Enter and Tab on prompt suggestions**

The Enter key took on a new job in Claude Code 2.0.70, released December 15, 2025: pressing it on a prompt suggestion accepted the suggestion and submitted it immediately. Tab kept its earlier role, accepting the suggestion for editing, so the text could be changed before being sent.